Claude Sonnet 5.6, Sonnet 5.5, Sonnet 5, and Sonnet 4.6 make up the Sonnet support for programmatic tool calling, the Messages API feature in which Claude calls your tools from code in a code execution container. All four models are listed on the Claude API, Claude Platform on AWS, Claude Models on Google Cloud (Anthropic managed), and Microsoft Foundry (hosted on Anthropic). Sonnet 4.6 is the sole 4.x Sonnet in the set.